The placement rules for mid-conversation system messages in the Claude Messages API (select models) cover any `role: "system"` entry with `text`, `tool_addition`, or `tool_removal` blocks. Three tests must all pass, or the request fails with a 400 error:

1. The entry comes directly after a `user` turn, which may contain `tool_result` blocks, or after an `assistant` turn ending in a server tool result.
2. An `assistant` turn comes next, or the entry is last in `messages`.
3. The entry does not separate a `tool_use` block from its `tool_result`.